`bash_20250124`, the Claude API's bash tool type, depends on a shell session whose state is stored client-side. The working directory, environment variables and created files persist from command to command because the developer's application keeps one bash process alive. Between conversation turns the same rule holds: maintaining that session is the application's responsibility, since Claude only requests commands and does not run them itself.